**Q: Do bash results in the Claude Messages API use the same block as other code execution results, or a separate one?**

Bash has its own block, `bash_code_execution_tool_result`. It takes a `tool_use_id`, an optional `cache_control`, and a `content` that is either a `bash_code_execution_tool_result_error` or a `bash_code_execution_result`. The result object has `stdout`, `stderr`, a numeric `return_code` and a `content` array of `bash_code_execution_output` items, each with a `file_id`.

```json
{
  "type": "bash_code_execution_tool_result",
  "tool_use_id": "<tool use id>",
  "content": {
    "type": "bash_code_execution_result",
    "stdout": "ok",
    "stderr": "",
    "return_code": 0,
    "content": [
      {"type": "bash_code_execution_output", "file_id": "<file id>"}
    ]
  }
}
```

Unlike `code_execution_tool_result`, which has three content types including an encrypted one, the bash block has two.